A marketing agency ranks its claude.ai projects by activity each week. One account team insists that its project is busy, but the report shows few messages, and another project is missing entirely.

An undercount in the Claude Enterprise Analytics API can cause this. The Get Chat Project Usage endpoint left out some messages in project chats, for example those sent after a chat moves into a Cowork cloud session, a sandbox where Claude runs code. Anthropic scheduled a fix for November 24, 2026, that counts most of those messages.

With the fix, `message_count`, `distinct_conversation_count`, and `distinct_user_count` can be higher, and additional projects can show up. It reaches back to data for November 20, 2026 (UTC), so the agency should pull those days again. Anything earlier is not recounted.